**Direct VPC egress for Claude apps gateway on Cloud Run**

Direct VPC egress, set up with the `--network` and `--subnet` flags of `gcloud run deploy`, attaches the Claude apps gateway service to a VPC so it can reach the private IP of its Cloud SQL for PostgreSQL store. The database must match: create the instance with `--no-assign-ip` and a `--network` value naming that same VPC. If the service isn't attached, or Cloud SQL has no private IP on the VPC, the gateway exits at boot with a Postgres connection-timeout error. The example deploy command uses:

```bash
--network="$VPC" --subnet=cc-gateway-subnet --vpc-egress=private-ranges-only
```